**A "Disconnect Claude billing" button in a settings screen**

A meeting-notes app for architecture firms wants a settings button that stops charging a firm's own Claude organization. With Linked billing in the Claude Platform OAuth beta, the back end does this by posting a revocation to `https://auth.claude.com/v1/oauth/revoke`.

The JSON body carries the `connection_id` (`ocon_…`) saved at linking time, plus the app's client authentication: `client_id`, the `jwt-bearer` URN in `client_assertion_type`, and the client assertion JWT in `client_assertion`. In Python, `httpx2` is already available because it ships with the Anthropic SDK.

```python
import os
from pathlib import Path

import httpx2

jwt = Path(os.environ["CLIENT_ASSERTION_FILE"]).read_text().strip()

response = httpx2.post(
    "https://auth.claude.com/v1/oauth/revoke",
    json={
        "connection_id": "ocon_01HV9Z",
        "client_id": "clid_01ABcDeFgHiJkLmNoPqRsTuV",
        "client_assertion_type": "urn:ietf:params:oauth:client-assertion-type:jwt-bearer",
        "client_assertion": jwt,
    },
    timeout=10,
)
if not response.is_success:
    raise RuntimeError(f"Revoke failed: {response.status_code} {response.text}")

print(response.json()["revoked_connection_ids"])
```

The printed list names the connections that the call ended.